Users of Claude Desktop on third-party (3P) whose Windows profiles drop their DPAPI keys between sign-ins must retype a saved API key at every sign-in. Wherever people type a key themselves, it should be kept where they can retrieve it. Users who lack the key can import an exported **JSON config** file that you send them. One delivery method serves both the users without the key and those Windows profiles: managed configuration. A key that arrives that way is never encrypted by the app or written to the `configLibrary/` files, so it can't turn unreadable as a saved key can.